An exact match between the reported results in an earnings update and the company's press release is one of the last things confirmed before delivery. So is publication within 48 hours of earnings, along with a clear display of old vs. new estimates and an explanation of what changed. The first page needs a rating that is clear, a price target that has been updated and key takeaways that are compelling. These four checks belong to the 5-Minute Final Review of the earnings-analysis skill in Anthropic's anthropics/financial-services GitHub repository.